**Q: What do `design_project_published` and `design_project_unpublished` mean? Published to whom?**

A: To the organization. In the Compliance API activity feed (`GET /v1/compliance/activities`), `design_project_published` is recorded when a Claude Design template or design system is published, which makes it discoverable by everyone in the organization it belongs to. The reverse, `design_project_unpublished`, is recorded when the template or design system is unpublished and so removed from that organization's shared gallery. Don't confuse either with `design_project_artifact_published`, which is a different event: a project's content being published as a claude.ai artifact. To list only the publishing events for templates and design systems:

```
GET /v1/compliance/activities?activity_types[]=design_project_published
```